**Q: I'm new to srt on Windows. `Invoke-WebRequest` and `dotnet restore` both fail on HTTPS inside the sandbox. What setting am I missing?**

None. In the Windows (alpha) sandbox of Anthropic Sandbox Runtime (srt), commands run under a restricted token, and Windows does not hand TLS credentials to such a token. A client that relies on Schannel, the operating system's TLS stack, therefore cannot complete an HTTPS handshake. The affected tools are:

- `System32\curl.exe`
- PowerShell `Invoke-WebRequest` and `Invoke-RestMethod`
- .NET `HttpClient`, and with it `dotnet restore` and NuGet
- `winget`
- anything else built on WinHTTP, WinINet or Schannel, including git with `http.sslBackend=schannel` and cargo, whose bundled libcurl uses Schannel on Windows

No workaround exists inside the sandbox, so run such a tool outside it.